No credential handling appears in this Python program, yet it can authenticate to the Claude API as a SPIFFE workload:

```python
import anthropic

client = anthropic.Anthropic()
message = client.messages.create(
    model="claude-opus-5-6",
    max_tokens=1024,
    messages=[{"role": "user", "content": "List three prime numbers."}],
)
print(next(block.text for block in message.content if block.type == "text"))
```

The settings live in the environment. The spiffe-helper sidecar writes the workload's JWT-SVID token to a file such as `/var/run/secrets/anthropic.com/token`, which the Anthropic Python SDK finds through `ANTHROPIC_IDENTITY_TOKEN_FILE`. It takes the `fdrl_...` rule ID from `ANTHROPIC_FEDERATION_RULE_ID` and also reads `ANTHROPIC_SERVICE_ACCOUNT_ID`, `ANTHROPIC_WORKSPACE_ID` and `ANTHROPIC_ORGANIZATION_ID`.